`InputRequiredResult` is a result type defined in Model Context Protocol (MCP) proposal SEP-2322, "Multi Round-Trip Requests" (created 2026-02-03, status Final). It extends `Result` and adds two fields, both optional. `inputRequests` holds the requests issued by the server, such as elicitation or sampling requests, that must be complete before the client can retry its original request. `requestState` is a string that the client passes back to the server on that retry. The SEP records the design as accepted; the current MCP specification is authoritative.

```typescript
export interface InputRequiredResult extends Result {
  inputRequests?: InputRequests;
  requestState?: string;
}
```